The accountants at a wholesale firm use the Claude app on the web. Each month they ask Claude to email the invoices, and Claude calls `send_invoices` on the company's remote MCP server. Sending everything takes about 10 minutes, and the tool times out. A developer made the tool send a progress update, a short message about how far along it is, after every invoice. The timeouts continued.

That fix addresses Claude Code, which restarts its timer at each update. The Claude app caps the whole call instead: four minutes in total for a remote MCP server, on both the web and desktop. Progress updates aren't enough to keep a long call running there.

The developer needs `send_invoices` to return before four minutes pass, tell Claude which invoices remain, and skip the ones already sent when Claude calls it again.